**Missing custom inference headers in Claude Desktop**

Custom inference headers were not sent by Claude Desktop v2.37337.1, released on 2026-10-13, when a configuration defined them only under the former key name, `inferenceGatewayHeaders`. That release treated the name as unrecognized and showed no deprecation notice for it. The managed configuration key that carries the headers is `inferenceCustomHeaders`.